**Q: We just moved to a Claude 4.7 model. Will our 2560x1440 monitor captures go through at full size?**

They will, though only just. Claude 4.7 and later models use the high-resolution image tier, which allows a long edge of up to 2576 px and up to 4784 visual tokens per image. An image costs `ceil(width / 28) * ceil(height / 28)` visual tokens, so 2560x1440 comes to 92 * 52 = 4784, exactly at the cap.

An image has to satisfy both limits. A 2000x2000 square is well under 2576 px on each side but costs 72 * 72 = 5184 tokens, so it exceeds the high-resolution tier's token limit and gets resized. Models outside the Claude 4.7 and later group have lower limits: 1568 px and 1568 visual tokens.